The effort level in Claude is changed in the model menu, next to the send button. When creating interactive PDF forms or converting static forms into them, the advice is to start with the default model and adjust effort to suit the form. Lowering the effort level gives faster answers on simple forms. Raising it is recommended for complex layouts or unique design elements.